**Can an employer see old personal Claude conversations?**

Yes, if those conversations are moved into the company's Claude Enterprise workspace. Once there, they are treated like any other organizational data: they fall under the organization's retention policies, and the Primary Owner is able to export them. This holds for all data transferred from a personal Claude account, not just chats. The transfer happens when a user picks "Bring what you can" in response to a domain claim, the admin-initiated process that closes personal accounts on a work email domain.